During a late-night check, an on-call engineer at an electric-scooter rental company fires a single curl request to see whether a new hire joined the Anthropic organization. The name is absent, and he nearly sends a second invitation.

The hire may be on a later page. Claude Platform's Admin API, located under `https://api.anthropic.com/v1/organizations/*`, does no automatic paging for curl. This request returns one page:

```
GET /v1/organizations/users?limit=10
```

Each further page takes another request, using the cursor pagination described in the Admin API reference; a cursor marks where the next page begins. He has to keep requesting pages before concluding anyone is missing. The Admin API key goes in the `x-api-key` or `authorization: Bearer` header. For a recurring check, the SDKs (releases from August 26, 2026 on) can page automatically.